**Tracking the "Let Claude work across apps" toggle**

To see when an organization switched "Let Claude work across apps" on or off, query the Claude Compliance API activity feed at `GET /v1/compliance/activities`. The two directions are logged as separate types. Turning the setting off produces `org_work_across_apps_disabled` (object `OrgWorkAcrossAppsDisabled`), while turning it on produces `org_work_across_apps_enabled` (object `OrgWorkAcrossAppsEnabled`). Both objects define `current_value` and `previous_value` as optional booleans that can also be null, so parsing code should tolerate a missing or null value in either one.